The verdict rubric in the SEC compliance checklist of Anthropic's Claude for Financial Advisors plugin has three levels. Fail means the content violates a general prohibition or a specific rule requirement as written and must be fixed before sending. Flag means a likely problem, or one that turns on context the review lacks, which a disclosure, qualifier or rewording may resolve; the fix is shown. Note means the content is acceptable as written but worth the reviewer seeing, with a best-practice improvement available.